**Q: I remember Claude Code plugin hooks refusing long text or silently dropping it. That's still the behavior, right?**

That describes the earlier behavior. Claude Code 2.1.290 changed plugin hooks so that long text is clipped and logged instead of being refused or dropped silently.

The release also changed what a mod's `$.process.spawn` call rejects with in one particular case: when another mod denies the call after the child has already run. In that situation, the rejection says that the call ran and that a plugin withheld its result. A mod author reading that rejection in 2.1.290 therefore learns two things, that the child did run and that the result was held back by a plugin.